A legal-drafting product uses Claude to prepare briefs, and the developer has tried several times to write down what sound reasoning looks like so that a model can grade it. The lawyers on the team reject each list as missing the point.

When even a rubric (a list of checkable quality criteria) is hard to write, a human spot-check is the fitting way to grade the eval. A small curated subset of outputs is graded by hand. For a question like whether a brief demonstrates sound reasoning, a handful of human-graded examples may be worth more than a hundred model-graded ones. The tradeoff is frequency: hand grading limits how often the eval can run, and that limit should be stated explicitly. The developer would pick a few representative briefs and have the lawyers grade those.